**Describing a custom tool's inputs in Claude Managed Agents**

The input parameters of a custom tool in the beta Claude Managed Agents API are described with JSON Schema. That schema has `type: "object"`, and it may add a `properties` map and a `required` array of strings. Either of those two can be omitted or set to null, as the example shows. The API calls this object `BetaManagedAgentsCustomToolInputSchema`.

```json
{
  "type": "object",
  "properties": null,
  "required": null
}
```